Production planning at a craft brewery means matching tanks, yeast batches and delivery dates. The developer building an assistant for it is tempted to grab the most powerful model on day one, and her colleague thinks that is premature.

On Claude Platform, Claude Opus 5.6 (`claude-opus-5-6`) is the recommended starting point for most workloads, so the first version can use it. Claude Fable 5.2 (`claude-fable-5-2`) is the step up. It is meant for demanding reasoning and long-horizon agentic work, meaning an agent pursuing a goal over many steps. It is also the choice when evals, the developer's own scored test cases, still fall short on Opus 5.6 at higher effort. She can therefore test on Opus 5.6, raise the effort, and switch if the results remain too weak. An organization that uses zero data retention should check the data retention requirements before choosing either model.